**Am I right that the Ashby plugin lets Claude create a new candidate, on top of updating existing ones?**

You are. `create_candidate` is one of four action tools on the Ashby plugin's Claude marketplace listing. The other three are `add_note_to_candidate`, `change_application_stage` and `consider_candidate_for_job`. Two of them line up with actions the listing describes in words: adding notes and moving stages directly from the conversation. These four close the list of 16 tools, after twelve whose names begin with `describe`, `filter`, `search` or `get`. The listing states that every action respects the user's existing permissions, with the connection made through user-level OAuth.